Every item is fetched when the `anthropic_beta_agents` data source of the Anthropic Terraform provider (`anthropics/anthropic`, public beta) is given no limit. A limit of 0 does not produce an empty list; it also fetches everything. To cap how many Claude Managed Agents agents are fetched, give a number to the optional `max_items` argument.

```hcl
data "anthropic_beta_agents" "everything" {
  max_items = 0
}
```